**Okta is asking me to choose a client authentication method for the service app that will call the Claude API. Which option do I pick, and what do I upload?**

For a keyless setup, select **Public key / Private key**, which is the `private_key_jwt` method, and register your workload's public JWK (JSON Web Key) on the app. The workload then proves its identity to Okta with an assertion JWT signed by its private key, so no shared secret is stored.

A client secret is the alternative, and it fits only when your environment can store one securely. With either method, Claude API Workload Identity Federation continues the same way: Okta returns a signed JWT, and the workload exchanges it with Anthropic for a short-lived access token.